**Rotated the exposed Beta token on our research preview MCP tunnel (Claude Enterprise). Close the ticket?**

Not yet. The response to a possibly exposed **Beta token** has two parts, and both belong to an Owner. The first is the rotation, which is used because this token has no **Revoke** and which disconnects the tunnel clients that use it. The second is contacting your organization's Anthropic account team.

Before you close anything, check whether more than the Beta token could be exposed. On a tunnel whose page shows a Beta token or says "Use connect tokens for this tunnel," you follow each case that applies. A possibly exposed Tunnels API key, cluster, host or Owner's account also requires revoking every active Tunnels API key.